**Q: I made a screen with Subframe in Claude and just want to send it to a colleague to look at. Can I get it out as a file?**

Subframe can export a design as a PNG, JPG or PDF so that you can share it with someone. The export works at two levels: you can export a whole page, or you can export a single component. This is separate from turning the design into code, which Subframe handles by having a coding agent implement the design in your codebase. For a colleague who only needs to see the screen, any of the three file formats will serve.